After moving a law firm's website to a new host, a freelance web developer gets a worried call: some practice-area pages have vanished from search results, and others load slowly. She needs a checklist of the technical places where a migration can go wrong.

The SEO & GEO & AEO Optimizer - Automations.app plugin, listed on the claude.com marketplace, covers this ground. According to its listing, it checks six technical items on a website: robots.txt (the file that tells crawlers what they may visit), sitemaps, indexing, canonicals (the tags that mark the preferred address of a page), site speed, and schema (structured markup describing page content). Missing pages point her toward the robots.txt, sitemap, indexing and canonical checks, while the slow loading falls under site speed. These checks are part of the plugin's 19 skills for technical SEO, GEO, AEO and AI search readiness.